**Learning to give Claude tools through the API**

Tool functions and tool schemas, handling message blocks and sending tool results are all taught in one sequence on Claude Academy. That sequence continues with conversations that use tools over multiple turns, working with several tools, and fine-grained tool calling, and it ends with lessons on two specific tools, text edit and web search. A developer looking for this material will find it in the "Tool use with Claude" module of the course "Building with the Claude API."